# Questions and answers: the Energy Aspects plugin for Claude

**What is it, and where is it listed?**
Energy Aspects is a Claude marketplace plugin whose page is claude.com/marketplace/plugins/energy-aspects. It opens Energy Aspects' energy market research and data to AI agents, which can reach the firm's research reports, real-time analyst commentary, and timeseries data directly.

**Who is behind the content?**
The content comes from Energy Aspects. According to the marketplace listing, it is "an independent research firm trusted by traders, investors, and energy professionals worldwide."

**Which markets does it cover?**
Oil, gas, and power are named, along with related markets.

**What numbers can an agent retrieve?**
The connector, as the listing also calls the plugin, includes a library of quantitative timeseries, that is, data series arranged over time. Prices are one subject of the library. The others are supply, demand, inventories, and flows.

**Can it query past releases of the data?**
Yes. The timeseries library supports point-in-time queries, which run against historical releases.

**How many tools does it provide?**
There are four, and every name begins with `get_`. They are `get_ea_live_posts`, `get_insight_and_data`, `get_publications`, and `get_timeseries_data`. The first name refers to EA Live posts, the intraday market commentary written by Energy Aspects analysts.